A skeptical marketing director asks whether letting staff pre-check their copy with AI shortens the wait for legal sign-off, and whether a lawyer still looks at it. Anthropic's December 2025 article answers both for its own legal team. After the team implemented its Claude-powered marketing self-review tool, in which marketers check content before filing a ticket, turnaround dropped from two to three days down to 24 hours. Content submitted for formal review is triaged to the right lawyer with the issues already flagged. The lawyer remains involved. "I still read the blog post. I'm still reviewing the work," notes Mark Pike, Anthropic's Associate General Counsel. "But this is helping us move with more speed." The figures are Anthropic's report about its own queues.